**Questions and answers: how crm-autopilot writes and reports an email activity**

These answers describe the happy-path log-email example of the crm-autopilot skill, part of Anthropic's small-business plugin, in which an email thread is logged to an existing HubSpot deal.

*Where does the write fall in the sequence?*
It is step 4 of six. The skill first identifies intent, gathers context, and resolves the contact and deal. It then executes, passes the approval gate, and reports.

*Which HubSpot properties does the activity use?*
Three are set. `hs_email_subject` takes the subject of the thread, `hs_email_text` holds a short summary of it, and `hs_timestamp` records when the latest message in the thread was sent. In the sample data that message arrived yesterday at 4:12pm, so the activity carries that time.

*What is the activity linked to?*
It is associated with both records: the contact (Sarah Lin in the sample) and the deal (Acme Q2 Expansion).

*Does the skill stop for approval before writing?*
In this example it does not. The user explicitly asked for the thread to be added, so the write happens inline and no separate gate applies. Because Sarah Lin was already a HubSpot contact, no announcement of a contact creation is needed either.

*What does the user see at the end?*
The report states which deal received the email activity, repeats the logged summary in quotation marks, and gives the timestamp. It adds "No contact created — Sarah was already on the deal." and finishes with a reference to the deal in HubSpot.